Organization instructions, set by owners on Claude Team and Enterprise plans, take precedence over individual user instructions when both are set and the two directly contradict each other. If the organization's instruction reads "Always respond in formal English" and a user's reads "use a casual tone," Claude answers formally. This prioritization relies on prompt-level instructions, so behavior may vary in rare edge cases involving direct contradictions. Owners should test their instructions to confirm the results.